To build and maintain collections of Unsplash assets through Claude, a user has six tools available. Their names indicate the operations. A collection is made with `create_collection` or `create_collection_from_bookmarks`, changed with `update_collection`, and removed with `delete_collection`. An asset goes in with `add_asset_to_collection` and comes out with `delete_asset_from_collection`. The Claude marketplace listing that provides this set is the Unsplash plugin, whose tagline is "Find and use free HD images."